`/goal` check-ins in Claude Code, which ask Claude to review background work that is keeping a goal waiting, were scheduled differently before v2.1.239. In those versions, only idle check-ins, the ones Claude Code delivers by starting a turn itself, backed off to longer intervals. A check-in delivered at the end of a turn recurred at the first interval, which is 30 minutes by default, instead of doubling up to four times that value.